Truncated results appeared when a model ran into a low tool limit, according to Stanislas Polu, CTO of the agent platform Dust. The defaults at the time were three tools per run and a maximum of eight, which he called too restrictive. After Claude became able to chain many steps accurately, with no version specified in Anthropic's case study, Dust rebuilt its agent execution loop around a ceiling of 24 tool calls per run.